A consultant who sets up software for small shops is reading how Anthropic's Small Business plugin lets owners build their own workflows. She wants to know where the detailed guidance lives on questioning an owner, on structuring the result, and on what tends to go wrong.

The build-agent skill, which turns a task an owner repeats by hand into a named skill, keeps that detail in three reference files. `reference/capture.md` covers getting a complete picture of the task without an interrogation. `reference/skill_authoring.md` covers the structure, the frontmatter (the header block of a `SKILL.md` file) and where approval gates belong, meaning the points where a skill pauses for the owner's say-so. `reference/gotchas.md` lists the failure modes that produce a skill nobody uses. The skill itself sits at `small-business/skills/build-agent/SKILL.md` in the GitHub repository anthropics/knowledge-work-plugins.